# Design note: an API key inventory screen

**Goal.** An internal screen shows an organization's Claude API keys in a table, backed by the beta List API Keys endpoint, `GET /v1/organizations/api_keys`.

**Columns.** The table follows the fields present on a key object in the endpoint's example response:

- Identity: `id` (such as `apikey_01BcDeFgHjKmNpQrStUvWxYz`), `name`, and `partial_key_hint`, a shortened form of the key such as `sk-ant-api03-R2D...igAA`.
- Classification: `key_type` and `status`. The `type` field, `"api_key"` in the example, gets no column.
- Dates: `created_at` and `expires_at`.
- Creator: `created_by`, an object with `id` and `type`.
- Acts as: `principal`, which in the example has `"type": "user_actor"` and `"user_id": "user_01WxYzAbCdEfGhJkMnPqRsTu"`.
- Scope: `scope`, which in the example has `"type": "workspace"` and `"workspace_id": "wrkspc_01AbCdEfGhJkLmNpQrStUvWx"`.

The `principal` and `scope` shapes above come from one example key, so the screen reads each object's `type` before reading its other fields.

**Controls.** Every query parameter of the endpoint is optional, which lets the screen open with a bare request and add a parameter only when a control is used. Filter controls map to `created_by_user_id`, `key_types[]`, `principal_ids[]`, `status` and `workspace_id`. The page-size selector maps to `limit`, and the Next and Previous buttons map to `after_id` and `before_id`.

**Workspace links.** Clicking a Workspace ID in the Scope column reloads the table with that ID in the `workspace_id` parameter, which filters keys by Workspace.

**Known gap in the default view.** Admin API keys are listed only when requested through `key_types[]`, so the unfiltered table states that it omits them.